Elena owns a translation bureau and has just hired three linguists. Her Claude Team plan has no room for them, and she wants the space ready before their first day.

She needs to add seats to the plan's total allocation, which only an Owner or Primary Owner can do:

1. Go to Organization settings > Organization and access.
2. Click "Manage" under "Total seats."
3. In the "Seat breakdown" modal, click "Add or change seats."
4. Click the "+" next to Standard or Premium.
5. Click "Next" to review the purchase details and billing impact.
6. Check the confirmation box and click "Confirm & purchase."

The new seats are prorated based on the billing cycle and charged immediately. If Elena only wanted to upgrade an existing member to Premium and had a Premium seat free, she would reassign that member in Organization settings > Members instead of buying.